A file read, search, or edit that hangs for as long as 10 minutes and then fails, while Claude Desktop is disconnected from an SSH remote session, points to the `allowedWorkspaceFolders` setting. With that setting, the call is waiting on Claude Desktop to check its path. The wait and failure are avoided only where the Claude Code engine running on the host does the path check on its own.